**Where can the sales data go?**

The head of operations at a furniture retailer lets her staff hand Claude spreadsheets in Slack. She asks the IT admin a plain question: once Claude is working on a file, which outside servers could it send the contents to?

For Claude Tag in an Anthropic-hosted environment, the admin can give a bounded answer. Data leaves the sandbox, the isolated compute where a thread's work runs, only to hosts that an allow layer covers and to GitHub through the GitHub proxy. Requests to any other host are blocked.

An admin controls all three allow layers: the allowed websites on each credential, the allowed domains, and the environment's network access level. That level defaults to **Limited access** and is set on the **Cloud environments** page in admin settings. The list of possible destinations is the hosts those settings cover, plus GitHub.